A code-migration bot for a web agency runs on Claude Sonnet 5.6 through the Messages API and gets planning help from a stronger model partway through each job. After the developer switches the helper from `claude-opus-5-5` to `claude-opus-5-6`, requests fail, although nothing else changed.

The bot uses the advisor tool (beta), where an executor model consults an advisor model mid-generation. Sonnet 5.6 accepts both Opus versions as advisors, so the pairing is valid. The thing to check is data retention. Claude Opus 5.6 is a Covered Model, meaning it requires 30-day data retention unless the organization qualifies to use it with zero data retention. When a Covered Model is the advisor and the organization or workspace doesn't meet that requirement, the request fails.

The developer can either meet the requirement or set the `model` field of the `advisor_20260301` tool back to `claude-opus-5-5`, which isn't a Covered Model.